**The hardest problems Block gave Claude Fable 5**

Claude Fable 5 had faced two especially hard problems at Block, according to Bradley Axen, Head of AI Capabilities, when Anthropic asked him in October 2026 for the hardest. The first was migrations of multiple thousands of pull requests (PRs), where Fable orchestrated the whole system that did the work. The second was keeping a codebase in the neighborhood of a million lines from growing tech debt every day. Block was shipping more PRs than ever and accumulating tech debt faster, so it had agents make daily or weekly passes across a whole codebase to find what to clean up and consolidate.